**Q: The first object just showed up in my S3 bucket after I enabled Enterprise Frontier Safeguards on Claude Platform on AWS. That means I can switch production over right now, correct?**

Not yet. Wait 10 minutes after the first new object appears under `slab/` or `safeguards-data/slab/`, and only then send real traffic to the workspace. The bucket to watch is the one selected under **Sealed Safety Data storage**.

Until your bucket selection takes effect, Sealed Safety Data (encrypted prompts, responses and model reasoning) might go to Anthropic-managed storage, even from a new workspace. Send only test requests with no sensitive data until the 10 minutes have passed. Enterprise Frontier Safeguards (EFS) is in beta.